A product manager for a structural-calculation checker asks for a one-word answer: did the cheaper Claude API configuration pass or not? An eval-driven cost search may not reduce to one word, because cost, mean quality and consistency can come out differently. In a measured migration on a frontier-hard eval, the winning configuration drew 11, 6 and 11 of 20 across three fresh confirm runs and failed the stability clause registered beforehand. The honest verdict had three parts: the cost cut was firm, mean quality was comparable to baseline within noise, and the configuration was noisier than baseline. The developer should answer the manager in the same form, stating each part from fresh runs on the team's own eval and naming extra run-to-run variation when it appears.